**`claude: approves` in Claude Approvals**

`claude: approves` is a setting on a rule in a Claude Approvals policy, the file `.claude/approvals.yml`. With it, Claude can approve a change that hasn't been reviewed. To get a review first, write the policy so that Claude approves only when Code Review passes. Code Review is another Claude Ship agent that reviews pull requests. Claude Approvals is a GitHub pull request check in public beta for Team and Enterprise plans.